Claude Code's auto mode classifier, which evaluates each agent action and blocks ones that look potentially harmful, has needed little tuning out of the box at Garner Health, Anthropic reported on August 7, 2026. Platform engineering manager Evan Magnussen made one adjustment. He configured auto mode not to approve actions that communicate with other people, such as sending Slack messages or emails.